**When streaming fails, Claude Code retries without streaming. I remember that retry being limited to about 21k tokens with no off switch. Still accurate?**

That description is out of date as of Claude Code 2.1.83. The retry you mean is the non-streaming fallback, and 2.1.83 increased both of its limits so that fallback requests are less likely to be truncated. The token cap went from 21k to 64k, and the local timeout went from 120s to 300s.

An off switch arrived in the same release. The environment variable `CLAUDE_CODE_DISABLE_NONSTREAMING_FALLBACK` disables the non-streaming fallback when streaming fails.